A backend developer lets Claude Code work in auto mode with sandboxing turned on. One command in a long task has to download packages from a registry, and he does not want that host left open for every other command Claude runs afterwards.

Claude Code 2.1.271 (September 14, 2026) added a per-command `allowed_domains` option for this situation. It came to three tools: Bash, PowerShell and Monitor. The hosts that a command needs are reviewed together with the command itself and opened for that command alone. Any other host is refused.

In his task, the registry becomes reachable for the download step only, and the opening does not carry over to the next command. The option was added for auto mode with sandboxing, so both have to be in use.